An engineer building a data-cleaning tool for museum catalogues has defined her agent and now needs a place in the cloud for it to work. She wants restricted network access, with package managers and MCP servers still allowed.

Claude Managed Agents handles this with an environment, a separately created resource that sessions point to by ID. In the TypeScript SDK it is created under `client.beta`:

```typescript
const environment = await client.beta.environments.create(
  {
    name: "my-dev-env",
    config: {
      type: "cloud",
      networking: { type: "limited", allow_package_managers: true, allow_mcp_servers: true },
    },
  },
);
console.log(environment.id); // env_...
```

The `config.type` value `"cloud"` makes it a cloud environment. Inside `networking`, the type is `"limited"`, and the two flags `allow_package_managers` and `allow_mcp_servers` are set to `true`. The returned `environment.id` has the form `env_...`, and she passes it as `environment_id` when starting a session.